**Q: My understanding is that a Claude Managed Agents agent must pick one mode: subagents or workflows or an advisor. Correct?**

No, they aren't mutually exclusive. Multiagent orchestration (beta) is configured in the `multiagent` block of the agent's definition, and that block has a `type`:

```json
{
  "multiagent": { "type": "multiagent_20261001" }
}
```

With `multiagent_20261001`, one agent can use subagents (tasks it delegates itself), dynamic workflows (programs that run many agents in the background) and an advisor model (mid-turn guidance) together. Each of the three can be turned on or off.

Amazon Bedrock is the exception. There the block takes only the `coordinator` type, and neither `multiagent_20261001` nor advisor models are available.